Strict tool use, the Claude API setting `strict: true` that holds Claude's tool inputs to a JSON Schema, allows protected health information (PHI) in only one part of an exchange: message content. Message content means the prompts sent to Claude and the responses that come back, and PHI there is protected under HIPAA safeguards. Tool schema definitions are outside that allowance.